**I'm writing a wrapper that alternates build and review runs, following cwc-long-running-agents, and I'm a bit nervous it'll spin forever. When should it quit?**

The README of anthropics/cwc-long-running-agents lists three exit conditions for a build/evaluate wrapper loop. Stop when the contract file (`test-results.json`, where each feature starts as `"passes": false`) has nothing left failing, when a cycle makes no changes, or when a budget is hit. The example script's `while` line tests only the first of these, by grepping for `"passes": false`.

To stop early by hand, run:

```bash
touch AGENT_STOP
```

The repo's `hooks/kill-switch.sh` halts every tool call while a file of that name exists at the project root.